**Q: Smartsheet connector for Claude: what does it do, and did anyone use it?**

It lets you view, create and manage your Smartsheet work directly from a Claude conversation. Its full name is the Smartsheet MCP Connector for Claude, and it supports 36+ operations on the Smartsheet work management platform.

The connector launched in March 2026. Anthropic's Smartsheet case study reports 1.76 million tool calls to it in the first 30 days, and 1,400+ organizations used the integration during that same period. Both figures describe that first 30-day window after launch.